Every request started failing with a 400 error after a developer on a chess-coaching app turned Claude Sonnet 5.5 up for deeper game analysis. The request body contained:

```json
"thinking": {"type": "between_tools"},
"output_config": {"effort": "xhigh"}
```

These two settings conflict. The `between_tools` thinking type makes Claude Sonnet 5.5 respond without thinking first, and `effort` controls how many tokens it spends. At `xhigh` or `max` effort, `between_tools` returns a 400 error. Those levels call for adaptive thinking, the default mode, in which effort shapes how often and how deeply the model thinks. Removing the `between_tools` setting resolves the failure.

A second question is whether the app needs that level at all. On Claude Sonnet 5.5, use `xhigh` or `max` only where your evals show a quality gain, so test the analyses against `high` before committing.